Imagine a Compliance Access Key (`sk-ant-api01-...`) whose final characters were cut off when it was stored. The shortened string corresponds to no usable key, so the Claude Compliance API cannot authenticate the request. Diagnosis starts by comparing what the client transmits with the secret recorded at key creation; should that record be faulty too, a new key is needed because the full secret is not shown again. The response for this kind of failure is a 401 `authentication_error` with the message `API key is invalid.`